**Q: Retrieval beats stuffing, as everyone knows. So my product handbook belongs behind a lookup tool rather than in the Claude API prompt, correct?**

Not reliably. A lookup tool shrinks the prefix, but the model may then spend discovery turns fetching passages it previously read inline, and those turns are billed. Anthropic's cookbook tested this on its workload: wrapping the manual in a tool cost the same as keeping it in the prompt with explicit cache breakpoints, and accuracy went down.

A document in the cached prefix is cheap, so leave it there when most calls consult most of it. If you try the tool version, run it against your eval and compare cost per completed task along with accuracy before keeping it.